Fifty is the most issues that one request can move into a Jira Cloud sprint. The issues are named in a body such as `{"issues":["PROJ-1","PROJ-2"]}` and sent to `POST /rest/agile/1.0/sprint/{id}/issue`. Sending issues to the backlog instead uses an `issues` list posted to `/rest/agile/1.0/backlog/issue`. Both Agile API calls, and the limit on the sprint move, are recorded in the jira-api skill's reference in Anthropic's claude-tag-plugins repository.

```
POST /rest/agile/1.0/sprint/{id}/issue    # max 50 issues
{"issues":["PROJ-1","PROJ-2"]}
```